The internal tools lead at a logistics company, Farah, maintains a Claude Code plugin with eighteen commands. Some are daily basics, some are administrative and meant for fewer people, and some automate workflows. One folder has become hard to maintain.

For this situation, the plugin-structure skill of Anthropic's plugin-dev plugin recommends a categorized structure in its component-patterns reference. That means multiple directories, one for each type of command:

```
commands/              # Core commands
├── build.md
└── test.md

admin-commands/        # Administrative
├── configure.md
└── manage.md

workflow-commands/     # Workflow automation
├── review.md
└── deploy.md
```

The reference suggests this layout for 15+ commands, clear functional categories, or different permission levels. Its stated advantages are that commands are organized by purpose, they are easier to maintain, and access can be restricted by directory. Farah's plugin has the command count, the categories and the differing permission levels, so the pattern fits.